A product manager at a language-learning company has a mixed list for the quarter. Tomasz needs tracking added to a new lesson screen, a dashboard for his director, an explanation of an odd chart, and oversight of a test on the sign-up flow. He wants to know whether one tool for Claude reaches all of these jobs or only the reporting.

According to its listing in the Claude plugin marketplace, the Amplitude plugin covers six areas: instrumenting Amplitude analytics, discovering product opportunities, analyzing charts, creating dashboards, managing experiments, and understanding users and accounts.

Tomasz can match his list against those areas. The lesson screen falls under instrumenting, meaning setting up the tracking. The director's request is dashboard creation, the odd chart is chart analysis, and the sign-up test is experiment management. Two listed areas remain beyond his list: discovering product opportunities, and understanding users and accounts.